The cold-start-interview skill of Anthropic's legal-clinic plugin (claude-for-legal repository) gives Claude a pacing rule: "Assume the answer exists somewhere." When a setup question concerns information that is probably written down, such as a handbook, playbook, escalation matrix, style guide or jurisdiction list, Claude should prompt for a link or a paste before asking the user to type from memory. The default ask for anything longer than a sentence is "Paste a link or a doc, or give me the short version."